After a server restore, an HVAC dispatch assistant loses one contractor's billing connection, and the contractor heard nothing about it. The restored database held a refresh token that the back end had already used hours earlier, and it sent that token again.

In Linked billing, the beta Claude Platform feature in which a customer's Claude organization pays for an app's usage, reusing a refresh token more than 30 seconds after its first use ends the connection, and no email goes to the customer.

Two other developer actions are equally silent. Removing the test user who approved a connection from the app's **Test users** list ends that connection without email. Deleting the app ends every connection at once, again without email. In these cases the developer has to tell affected customers directly.